**Can my approval rule tell which MCP server a Managed Agents tool call targets?**

*I write approval logic keyed on tool name. With several MCP servers attached, the bare name doesn't tell me enough. Rust SDK.*

Yes. The `AgentMcpToolUse` stream event in Claude Managed Agents (beta) has an `mcp_server_name` field alongside `id`, `name` and `input`. Join server and tool into one key and pass that to your rule:

```rust
use anthropic::types::beta::sessions::events::{
    BetaManagedAgentsAgentEvaluatedPermission as Permission,
    BetaManagedAgentsStreamSessionEvents as Event,
};

match event {
    Event::AgentMcpToolUse(call) if call.evaluated_permission == Some(Permission::Ask) => {
        let name = format!("{}/{}", call.mcp_server_name, call.name);
        confirm(&call.id, approve(&name, &call.input)).await?;
    }
    _ => {}
}
```

Both helpers are yours. `approve` returns a `bool`, and `confirm` sends `BetaManagedAgentsEventParams::user_tool_confirmation` with the call's ID and an `Allow` or `Deny` decision.